# From a one-machine trial to a shared console

A self-hosted Claude Managed Agents server includes a console, a webpage for creating agents and running sessions in a browser. There are two ways to get people signed in to it, and they suit different stages.

For a trial on a single machine, the release ships with a mock sign-in provider. It is the alternative to the full setup when the goal is only to try the console.

For a console that a team shares, an administrator performs a one-time setup with three parts. The administrator first configures single sign-on, including the login that developers use from a terminal. Next comes serving the console over HTTPS. Last, the console's address is added to the application in the identity provider.

HTTPS is what separates local use from shared use. Sign-in over plain HTTP functions at `localhost` and `127.0.0.1` and nowhere else, so a plain HTTP link with any other hostname won't let a colleague sign in. The remedy is a proxy that terminates TLS, placed in front of port 8400.

Once the three parts are finished, the administrator tests them by signing in as anyone else would. The console lives at the address that applications already call. When they call `https://cma.example.com`, the page to open is `https://cma.example.com/`. Clicking **Continue with SSO** starts sign-in through the identity provider. The server API key isn't a fallback for this test, because the console doesn't accept it.